# Configuration review: a label list that blocks nothing

A colleague submitted this `managedMcpServers` entry for Claude Desktop's local Microsoft 365 connector and reported that Claude still read a Word file carrying the listed Microsoft Purview sensitivity label.

```json
{
  "name": "Microsoft 365",
  "server": "microsoft365",
  "tenantId": "DIRECTORY_TENANT_ID",
  "clientId": "APPLICATION_CLIENT_ID",
  "sensitivityLabel": [
    { "labelId": "LABEL_GUID_1", "effect": "block" }
  ]
}
```

**Comment 1: the field name is misspelled.** It must be `sensitivityLabels`. A misspelled name blocks nothing, and managed devices show no error. Putting the list inside `toolPolicy` or on another kind of entry fails the same way. To confirm, search `main.log` for a line that names the field as written here, `sensitivityLabel`.

**Comment 2: if the file is still readable after the fix,** two causes remain. The device may run an earlier Claude Desktop version (file checks start at 2.37337.1, email checks at 5.1231.0), or Microsoft may have reported no label or a different label. In the connector's log, `mcp-server-office365-builtin.log`, the `read_sensitivity_labels_observed` line for files, or `mail_sensitivity_label_checked` for email, has an `observedLabelIds` value to compare with the list.

**Comment 3: check how devices receive this entry.** Where there is no device-management profile, the user can edit the configuration and delete the list.

**Comment 4: this list has no effect on the remote Microsoft 365 connector.** A remote connector entry follows the labels blocked by a Claude Enterprise organization, if one has connected the tenant.